**The server rule for MCP tunnel routes**

The server rule in a Claude Enterprise MCP tunnel limits what a route may point at. Acceptable targets are MCP servers that require OAuth and, when sign-in depends on it, the authorization server those MCP servers use. Two conditions call for giving the authorization server a route of its own for OAuth sign-in through the tunnel: it sits inside your network, or its source-IP allowlist blocks Anthropic. Either condition is enough.